An email that has gone out is hard to take back, and the same holds for deleted data or a call made to an external API. A developer may therefore want the user to confirm before a Claude API agent takes such a step. When the step is buried in `bash -c "curl -X POST ..."`, putting a confirmation in front of it is difficult. Exposing it as a dedicated tool, such as `send_email`, makes it easy to gate.